**Code review: a channel setup script for the Claude Tag API**

This Python script uses the Claude Tag API (beta, Claude Enterprise only), which configures Claude Tag, the feature in which Claude answers mentions in Slack. The submitted version:

```python
import anthropic

client = anthropic.Anthropic()

workspaces = client.beta.organization.claude_tag.slack_workspaces.list()
workspace = next(iter(workspaces))

channel = client.beta.organization.claude_tag.slack_channels.create(
    slack={"workspace_id": workspace.id, "channel_id": "C05HJKL6MNP"},
    settings={"instructions": "Answer in the language of the question."},
)
saved_id = "C05HJKL6MNP"
print("Claude has joined the channel")
```

**Wrong workspace ID.** `workspace.id` is the API's identifier for the `slack_workspace` object, a value like `slws_011CZkZnWa7xPc3uJfZe5LgT`. The `slack` argument takes Slack's identifiers, so pass `workspace.slack.workspace_id`, which looks like `T01ABCD2EFG`. The channel ID is correct: it comes from the channel's details in Slack.

**Wrong ID saved.** Later changes to this channel's settings are addressed by the API `id` on the returned `slack_channel` object, such as `slch_011CZkZmRt4vNq8sHbYw2KdX`. Slack's `C05HJKL6MNP` is not the ID to send for that purpose.

**Misleading message.** The `create` call assigns the channel an API ID and stores settings. Claude is not added to the Slack channel by it.

**Reruns.** When the channel is already set up, running the script overwrites `instructions`, because that setting is sent, and leaves unsent settings as they were.

The corrected lines:

```python
channel = client.beta.organization.claude_tag.slack_channels.create(
    slack={
        "workspace_id": workspace.slack.workspace_id,
        "channel_id": "C05HJKL6MNP",
    },
    settings={"instructions": "Answer in the language of the question."},
)
saved_id = channel.id
print(f"Settings stored for {saved_id}")
```